**SSO fails on self-hosted Claude Managed Agents: 401 vs 403?**

*One colleague gets a 401 with her OIDC token and another gets a 403. Same problem?*

They are two different failures. A `401` says the token itself didn't pass one of the server's checks. Search the server log for `oidc token`, and that line gives the reason.

A `403` at sign-in says that none of the groups in the token match a `roles` entry, the group-to-role mapping in your `auth.issuers` entry. The log line for this case contains `token holds no role`. For that colleague, compare the groups in the token with the `group` values you listed.

| Response | Log text |
| --- | --- |
| `401` | `oidc token` |
| `403` | `token holds no role` |